`reason_code` (`reasonCode` in Java and PHP, `ReasonCode` in C# and Go) belongs to the `evaluation` object on Claude Managed Agents (beta) tool use events. It is recorded under the `auto` permission policy when the outcome is `ask` or `deny`. An allowed call has none, and its `evaluation` is simply:

```json
{"type": "auto", "evaluated_permission": {"type": "allow"}}
```

Use the value to branch in client code and to keep in audit records. It is not text to show to end users.